**When to compact a conversation yourself in auto mode**

Shortening the conversation by hand becomes necessary in Claude Code when its own compaction attempt didn't work and auto mode's classifier still can't check actions. Two messages signal this: `Auto mode classifier transcript exceeded context window`, or a denial reading `gave no verdict (the conversation is too long for the check)`. Respond to either with `/compact`, and re-enable auto-compact in case you had disabled it. Both can follow the failed compaction that a `was not reviewed and did not run` denial announced.